`company-profile.md` is the shared profile file for Anthropic's claude-for-legal plugins. It holds the company name, industry, jurisdictions, practice setting and stage, at this path:

```
~/.claude/plugins/config/claude-for-legal/company-profile.md
```

When a user changes one of those values through the Legal Builder Hub `customize` skill, the skill tells Claude to write the change to this file and to note that it affects all 12 plugins.